Every time the on-call rotation changes, Dana takes a screenshot of the planner Claude built for her and pastes it into the team chat. Within a day, three versions are floating around and nobody knows which is current.

The planner is a Claude artifact, a page that opens beside the conversation and has its own link. Sharing it lets the whole team view and edit the same one. Dana clicks Share and picks one of two routes. She can add her teammates by email, or she can share the artifact with everyone in her organization and send them the link.

People she adds can comment at first, so she gives more access in Share to teammates who should change entries. On Team and Enterprise plans, the organization-wide option lets anyone there open the planner, including people who never received the link.